**Worktree in the Claude Desktop Code tab**

**Worktree** is an option in the Code tab of Claude Desktop, the tab that holds Claude Code. In a project that is a Git repository, turning it on before you start a session runs that session in its own Git worktree, which is an isolated copy of the project. The option is off by default. While it is off, Claude works directly in the project folder. Git must be installed for this isolation to work.